Pharmacy-shelf planograms come out of a retail-merchandising tool as spreadsheets built by an agent. Occasionally the tool reports "no file produced" for a job that clearly finished, and the developer has started rerunning whole jobs.

No rerun is needed, because this is a timing effect in Claude Managed Agents, a beta feature that uses the `managed-agents-2026-04-01` header. The agent saves its output files to `/mnt/session/outputs/` in the sandbox. They show up in the Files API list (filtered with the session ID as `scope_id`, which requires that header on the list request) shortly after the agent finishes writing them. That can be a few seconds after the session has already gone idle.

When the planogram is missing from the first listing, wait briefly and list again. As soon as a file is listed, its upload is complete and the tool can download it.